**Q: Need the AWS CLI one-liner to dump the policy on the KMS key we use with Claude.**

Run `aws kms get-key-policy` with the key's region, its ARN and the policy name `default`:

```bash
aws kms get-key-policy \
  --region <REGION> \
  --key-id <KEY_ARN> \
  --policy-name default
```

It prints the key policy of the AWS KMS key that serves as your customer-managed encryption key (CMEK). The output is useful when verification fails, because you can read the `org_uuid` and `compartment_uuid` conditions directly. On Claude Platform on AWS, compare the output with the policy on the setup page when attaching the key fails.